**I avoid typing "workflow" in Claude Code prompts because it kicks off a dynamic workflow. Do I still need to?**

Not on 2.1.160 or later. The word did once trigger a dynamic workflow, a run in which Claude orchestrates many background agents. Claude Code 2.1.157 (May 29, 2026) offered two remedies: a "Workflow keyword trigger" setting in `/config` that stopped the word "workflow" from starting one, and backspace pressed right after the trigger keyword, which dismissed the workflow request as alt+w did instead of deleting a character. Then 2.1.160 (June 2, 2026) renamed the trigger keyword from `workflow` to `ultracode`. After that change the word "workflow" no longer triggered a run, while asking for one in your own words still worked.